**One prompt that answers each new review in the same voice**

An app on Claude Platform that drafts replies to many reviews can keep its samples fixed and swap in only the newest review. To build this, state what Claude should match, list past reviews with each posted reply after a blank line, and end with an instruction plus a placeholder that the app fills in. Dots mark omitted samples:

```text
Match Sam's voice and length.

<examples>
<example>
Product: House Espresso, ground
Rating: 3 out of 5
Review: Meh.

Fair enough. Tell me how you brew it and I'll point you at a better bag.
Sam
</example>
...
</examples>

Write the reply to this review:

{review}
```

The structure relies on `<example>` blocks inside `<examples>` tags, followed by the `{review}` placeholder.